A freelance grant writer asks Claude for help with cover letters, but the results read like anyone could have written them. Her clients know her style and notice when a letter sounds flat and interchangeable. She wants an assistant that writes the way she does.

Idiolect is a plugin listed in the Claude marketplace for this purpose. Its one-line description is "Make Claude write in your real writing voice." The listing presents it as the alternative to generic AI prose: Claude writes in the user's own voice. To start, she opens the Idiolect page at https://claude.com/marketplace/plugins/idiolect and selects "Add to Claude". She then captures her voice from a few things that she has actually written, and Idiolect builds a profile of how she writes.